**The Unified Claude default overrides older tab keys**

The Unified Claude default in Claude Desktop on third-party platforms (3P) turns on chats and tasks even when `chatTabEnabled`, `chatAdvancedFileAnalysisEnabled`, or `coworkTabEnabled` is `false`. Since December 17, 2026, that includes a configuration that used those keys to leave only Code on. Keeping only Code requires this setting:

```json
{
  "desktopHome": "off"
}
```

The Enterprise Admin Console makes the change for an organization whose settings left only Code on.